Someone tuning custom instructions in Claude Code often wants to reword the text, continue the same conversation, and see the change immediately. The default gets in the way: the prompt is recorded at the first request, and later wording waits for compaction or a new conversation. Turning off that reuse makes Claude Code regenerate the system prompt with each request, so the latest text applies across `--continue` launches. The switch for this is `--system-prompt-snapshot` with the value `off`, available from v2.1.257.

```bash
claude -c --append-system-prompt-file ./style-rules.txt --system-prompt-snapshot off
```